**`stop_reason: "tool_use"` on a bash tool request**

`stop_reason: "tool_use"` marks a Claude API response in which Claude calls a tool. When the tool is the bash tool (`bash_20250124`), the response content includes a `tool_use` block with an `id`, the name `bash` and an input that holds the command. Asked to list the Python files in the current directory, `claude-opus-5-6` returns a block like this:

```json
{
  "type": "tool_use",
  "id": "toolu_01A09q90qw90lq917835lq9",
  "name": "bash",
  "input": {
    "command": "ls *.py"
  }
}
```

The application runs `input.command` in its bash session and sends the output back as a `tool_result`.